**Q: We opened a new cost code and need it available as a tag value on Claude Enterprise projects. Can that be done by API?**

Yes, through the Admin API for project tags, which is in beta. Project tags classify Claude Enterprise usage and cost, and each tag has a list of values. An Enterprise Admin API key with `write:project_tags` can add your new value to that list, then set or remove tags on individual projects.

To view the organization's tags, their value lists, or the tags already on a project, add `read:project_tags`. Both scopes act on projects across the organization, private projects included. The Claude Help Center article "Track spend by cost code with project tags" says which organizations can use the feature.